An engineering manager named Tom replies inside a Slack thread to ask Claude which recurring jobs it has. The answer mentions one job, yet he sees at least three different automated posts in the channel each week.

The short answer comes from where he asked. Claude Tag calls these scheduled jobs routines, and a plain-language question sent from inside a thread lists that thread's own routines first and may leave out the rest of the channel's. Tom has two ways to get the complete set. He can ask for "every routine in this channel", or he can send the command that lists the channel's routines wherever it is sent, including inside a thread:

```text
@Claude !scheduled
```

The everyday phrasing "what routines do you have set up in this channel?" also lists routines, with the same thread caveat when he types it in a thread.